**I just installed Anthropic's bio-research plugin and have no idea where to begin. Is there something that shows me around?**

Yes, the plugin has a skill named `start` for that purpose. The bio-research plugin lives in Anthropic's GitHub repository anthropics/knowledge-work-plugins, and its `start` skill sets up your bio-research environment and explores the tools available to you. Its description names three occasions for using it. The first is when you are getting oriented with the plugin for the first time. The second is when you want to check which literature, drug-discovery or visualization MCP servers (the plugin's integrations with data sources and tools) are connected. The third is when you want to survey the plugin's analysis skills before starting a new project.